A farm co-op's harvest planner asks Claude Opus 5.6 for two deliverables at once: a yield spreadsheet and a short deck for the members' meeting. The developer searches the reply text for the file contents, expecting to decode them and save them to disk.

That is the wrong place to look. With Agent Skills on the Messages API (packages of task instructions and files, here the pre-built `xlsx` and `pptx` skills), generated files are written inside the code execution container. What comes back in the response is a file ID for each file, so this request yields two IDs. The planner retrieves the bytes from the Files API, one download per ID. In the Python SDK:

```python
for file_id in file_ids:  # IDs collected from the response
    client.files.download(file_id)
```

Over raw HTTP, the same download is `GET /v1/files/{id}/content`.